Imagine an eval whose score relies on a Claude agent calling one particular tool. Until you have seen that tool in the agent's tool list, the score cannot be trusted. The same holds for a memory store the agent saves to or a file it is meant to read. For stored data, put a value in and get it out again by the eval's own route, not a side channel. In the `/claude-api hillclimb` workflow for improving an app against a fixed eval, this single end-to-end test is the probe proving that the mechanism is wired.